**Side by side: Claude Opus 4.7 and Claude Haiku 5.5**

The legacy Claude Opus 4.7 and the lowest-priced model in the current lineup, Claude Haiku 5.5, match on more specifications than their prices suggest.

| | Claude Opus 4.7 | Claude Haiku 5.5 |
| :-- | :-- | :-- |
| Base input / output per million tokens | $5 / $25 | From $0.10 / $0.50 |
| Context window | 1M tokens | 1M tokens |
| Max output, synchronous Messages API | 128K | 128K |
| Thinking | Adaptive | Adaptive |
| Default effort on the Claude API | `high` | `medium` |
| Reliable knowledge cutoff | January 2026 | June 2026 |

**Shared traits.** Under adaptive thinking the model chooses how much to think, guided by the effort parameter; the manual `budget_tokens` mode of earlier models is called extended thinking. These two models carry the plain "Adaptive" label, whereas Claude Fable 5.2, Claude Opus 5.6 and Claude Sonnet 5.6 are "Adaptive (always on)". Both also reach 300k output tokens on the Message Batches API with the `output-300k-2026-03-24` beta header, along with Claude Opus 5.5, Claude Opus 5, Claude Opus 4.8, Claude Opus 4.6, Claude Sonnet 5.5, Claude Sonnet 5 and Claude Sonnet 4.6.

**Where the remaining models fall.** All three offer the same 1M context and 128K synchronous output.

- Claude Fable 5.2 costs $8 / $40, defaults to `high` effort and has a June 2026 cutoff.
- Claude Opus 5.6 costs $4 / $20, defaults to `medium` and has an October 2026 cutoff.
- Claude Sonnet 5.6 costs $2 / $10, defaults to `medium` and has an October 2026 cutoff.

The cutoff, the date through which knowledge is most extensive and reliable, is earliest on Claude Opus 4.7. A model listed without any default effort doesn't support that parameter.